One unconfigured connector is enough to stop a prior authorization review before any input files are requested. The startup check looks for CMS Coverage MCP (coverage policy lookup), ICD-10 MCP (diagnosis code validation) and NPI MCP (provider verification). A gap produces an error listing the missing connectors, followed by an exit, while a complete set produces no message at all. Claude is given this procedure by `prior-auth-review-skill` in Anthropic's GitHub repository anthropics/healthcare.